**Who becomes the owner of a new Claude Console organization**

Ownership of a new Claude Console organization goes to the person who performs the sign-up, so the intended owner should do it. The process needs a work email that isn't yet registered with Anthropic, entered via "Continue with email", "Continue with Google", or, on domains with single sign-on, "Continue with SSO". After verifying by emailed link, the person supplies organization name, entity type, country, and intended use, then chooses "Complete setup". They arrive in the new organization, which includes a default Workspace, holding the role of Primary Owner.